**Q: As I understand it, the Anthropic Terraform provider never puts the MCP tunnel's token into Terraform, so I can't read it from the resource. Correct?**

That's correct. On the `anthropic_beta_tunnel` resource, which manages an MCP tunnel that lets Anthropic reach MCP servers inside a private network, the tunnel's token is not one of the attributes. Because it isn't an attribute, Terraform does not store it. The read-only values that the resource exposes are `id`, `domain`, `created_at` and `archived_at`, and the token is not among them. When you need the tunnel's token, get it from the Console or from the API.